**Someone told me the Chatway WooCommerce plugin for Claude puts Instagram DMs and WhatsApp in the same inbox as website chat. True?**

Yes. According to its listing in the Claude marketplace, WooCommerce Customer Support by Chatway lets you manage five channels in one shared inbox: website live chat, WhatsApp Business, Instagram DMs, Facebook Messenger and email. The WhatsApp product it names is specifically WhatsApp Business. For setup, the plugin includes a skill called chatway-connect-channels, which connects WhatsApp Business, Facebook Messenger, Instagram and email to a Chatway inbox and checks which of them are already connected.